**I added a hook that rewrites test commands in Claude Code. How can I tell it's really firing?**

*It's a PreToolUse hook on Bash that pipes `npm test` through `tail`, and I can't see any sign of it.*

Two checks are available. First, run `/hooks` and confirm that your hook is listed under PreToolUse.

The other check shows the rewrite in action. Launch Claude Code with a debug log:

```bash
claude --debug-file ./claude-debug.txt
```

Then ask Claude to run `npm test` and open `claude-debug.txt`. When the hook rewrites the command, the file contains a `modified tool input keys` line, and that line lists `command` together with the other Bash input fields.